Digests that you pinned survive a move to a newer release, and that shapes the preparation for anyone who built MCP tunnel stack images for a forward proxy in Claude Enterprise. Those images have to be built again on the new release, with their digests pinned, ahead of the change. Teams that serve the stack from their own registry have a parallel chore, which is getting the new images copied in. Neither is a one-time job: both come before every upgrade of the tunnel stack.